**Claude Managed Agents across early Anthropic.Bedrock releases**

The Anthropic C# SDK's Anthropic.Bedrock package built up Claude Managed Agents (CMA) support over four 0.x releases. Version 0.3.0 (2026-04-08) added support for Claude Managed Agents. Version 0.6.0 (2026-04-23) brought the CMA Memory public beta. Version 0.8.0 (2026-05-06) added Managed Agents multiagents and outcomes, webhooks and vault validation. Version 0.10.0 (2026-06-09) added Managed Agents deployments and environment variable credentials.